Every prompt tweak for a food-truck menu writer currently means redeploying the service, because only the deployed service account can call Claude. The owner-developer would rather iterate from his own machine, signed in as himself.

With Claude Models on Google Cloud (Anthropic managed), whichever identity makes the calls needs `roles/claude.user` on the project. That role allows sending messages and counting tokens, and it can be granted to a personal Google account for local development:

```bash
gcloud projects add-iam-policy-binding my-project-id \
  --member="user:you@example.com" \
  --role="roles/claude.user"
```

He replaces `my-project-id` with the real project ID and `you@example.com` with his Google account's email address. The member prefix is `user:` for a person, where a service account would use `serviceAccount:`.

The command works only for someone with permission to change the project's IAM policy. His account also needs Application Default Credentials before local calls will run.